Drawing a system diagram for a bicycle-repair chain's parts-lookup assistant, a developer puts a box around everything on AWS and stops at the model call. She can't tell whether it belongs inside the box, who can reach the machines that run it, or whether her request code needs a new format.

With Claude in Amazon Bedrock, the call belongs inside. Inference runs on infrastructure that AWS manages, with zero operator access, which means that Anthropic personnel have no access to the inference infrastructure. An application, including a sensitive one, can be built entirely within the AWS security boundary.

Her request format carries over as well. The `bedrock-mantle` endpoint serves the Messages API at `/anthropic/v1/messages`, in the same shape as the Claude API. Claude Platform on AWS is a different offering: Anthropic operates it, with AWS Marketplace billing.